An IT administrator at a logistics firm is asked to set up a Claude plugin for the analytics group. Before he does, he wants to know two things: which online address the plugin reaches, and whether any part of it runs on the analysts' own laptops.

The Alteryx plugin's listing in the Claude plugin marketplace answers both under "What's included", where two connections are named. The first is called "Alteryx", and it connects to us1.alteryxcloud.com. The second is called "Alteryx Local", and it runs on the user's computer. For his setup notes, the administrator can record us1.alteryxcloud.com as the address given for the "Alteryx" connection and mark "Alteryx Local" as the part that runs on each analyst's machine.